**Parsing a token response whose fields come and go**

A parser that demands every field will fail on some valid responses from signing in with Claude (beta), because the scopes decide what is present. Without `openid` in `scope`, there is no `id_token`. A sign-in lacking `offline_access` yields no `refresh_token`. And when that token is missing, so is the count of seconds it has left, which is the `refresh_token_expires_in` field.